Priya runs her company's build machines and has just sent their Claude Code sessions through a gateway VM. She loaded one certificate onto the runners and wonders whether that is enough.

It isn't. Behind the self-hosted Agent Proxy, a public beta of Claude Code, a self-hosted runner has to trust two certificate authorities (CAs): the proxy's interception CA and its serving CA. The requirement covers the runner itself and every session on it, git included, and it also applies to calls to `api.anthropic.com`, so Anthropic API traffic gets no exemption.

One setup changes the pair. If Priya puts a TLS terminator in front of the proxy, the CA that signs the terminator's certificate takes the place of the serving CA. Her runners then trust the interception CA plus the terminator's CA.